**I've been told the Sumble plugin for Claude has separate tools for company lists and for contact lists. Is that right?**

Yes, the Sumble plugin provides two parallel sets of four. For lists of organizations, the tools are `ListOrganizationLists`, `GetOrganizationList`, `CreateOrganizationList` and `AddOrganizationsToList`. For lists of contacts, they are `ListContactLists`, `GetContactList`, `CreateContactList` and `AddContactsToList`. Both sets follow the same naming pattern of List, Get, Create and Add. Sumble's Claude marketplace listing describes the capability as building and managing account and contact lists without leaving your conversation.